**Q: My git config has `push.default` set to `upstream`, and my feature branch tracks `main`. If Claude Code runs `git push`, will my half-finished work land on `main`?**

Not by accident, as of Claude Code 2.1.361 (January 6, 2027). That release changed Claude's `git push` so that it uses `push.default=simple` when your own setting is `upstream`. The purpose was to cover your exact setup: a branch that tracks `main` no longer gets pushed there unintentionally.

When you do want `main` updated, ask for it by name, for example "push these commits to `main`." To see whether your installation has the change, check the version:

```bash
claude --version
```